Why would a session stop making progress right after the agent calls a tool you added? Check whether anything serves that tool. Workers for self-hosted sandboxes in Claude Managed Agents (beta) handle only their registered tools, so a custom tool that exists in the agent's declaration alone gets no reply from the worker. With no other client answering either, the session remains paused until some code posts the result. The stop reason reported for this pause is `requires_action`.